A "Test connection" button in a construction-scheduling app currently starts a whole agent session and asks it to read one file, only to learn whether the site manager's OAuth sign-in to a document MCP server is good.

Claude Managed Agents (beta) has a dedicated operation for the check. The sign-in is stored as an MCP OAuth credential in a vault, which holds secrets that Anthropic manages on the developer's behalf. McpOauthValidate validates such a credential:

```
POST /v1/vaults/{vault_id}/credentials/{credential_id}/mcp_oauth_validate
anthropic-version: 2026-10-21
anthropic-beta: managed-agents-2026-04-01
x-api-key: <key>
```

The button's handler sends this request with the vault ID and the credential ID. The method is `POST`, and the final path segment is written with underscores. The operation is for MCP OAuth credentials; vaults also store static bearer tokens and `environment_variable` credentials, which are different kinds.